**Q: I typed `/fork` by itself and the copy just sits there doing nothing. How do I get it moving?**

A copy made without a prompt waits for its first instruction. In Claude Code you can send one in two ways. Run `claude agents` to open agent view (research preview), select the copy's row, and press `Space`; the selected row shows `space to send it a prompt` while it waits. Or attach from the shell with `claude attach <id>`, using the session ID from the fork confirmation.

Next time, put the task in the command so the background copy of your conversation starts working immediately:

```text
/fork open a draft pull request with the work so far
```